Handling an error differently from an agent reply requires knowing which concrete event a Claude Managed Agents session stream just produced. In Go, `stream.Current()` yields a union value, so the code converts it and branches with a type switch; within each branch the variable `event` has that branch's type. The conversion method in the Anthropic Go SDK's beta sessions API is `AsAny()`.

```go
for stream.Next() {
    current := stream.Current()
    switch event := current.AsAny().(type) {
    case anthropic.BetaManagedAgentsAgentMessageEvent:
        for _, block := range event.Content {
            fmt.Print(block.Text)
        }
    case anthropic.BetaManagedAgentsSessionErrorEvent:
        fmt.Printf("\n[Error: %s]\n", event.Error.Message)
    }
}
```